On a shared workstation at an architecture firm, a developer keeps a separate settings folder for Claude Code and points to it with an environment variable. She signed in with `ant auth login`, yet Claude Code seems to act under a different login than her terminal commands.

Normally, Claude Code and the Claude Agent SDK honor the same profile resolution as the `ant` CLI, Anthropic's command-line tool for the Claude API. A profile here is a saved OAuth login, and one sign-in usually serves all three.

The exception needs two conditions together: `CLAUDE_CONFIG_DIR` is set, and that directory has a profile of its own, named `claude-code-` followed by eight characters. Her custom folder is the place to check. If it holds such a profile, the shared resolution does not apply. If the variable is unset, or the directory has no such profile, the shared resolution holds.